The finance manager at a language school has noticed that the TikTok advertising bill keeps rising while enrolments stay flat. Before approving next month's budget, she wants to know which parts of the spending bring nothing back.

The TikTok Ads Skills by PaidSync.ai plugin for Claude includes `tiktok-wasted-spend`, a skill that finds TikTok ad spend that is not paying back. It looks for ad groups and ads that have cost but no conversions. It also picks out cases where cost per result is far above target, along with placements and audiences that only buy cheap views. The manager can ask the marketing team for TikTok Ads Manager exports and have the skill work from those, or the team can run it live through the bundled PaidSync connector.